**Integrating several scRNA-seq studies in one call**

Several single-cell RNA-seq studies can be integrated in a single call by placing each AnnData object in a dictionary keyed by its batch name. The call hands back the integrated AnnData together with the trained model. Unless overridden, it uses 2000 highly variable genes, 30 latent dimensions, the batch key `"batch"` and no labels key. The scvi-tools skill in Anthropic's bio-research plugin defines this function as `integrate_datasets`.

```python
adatas = {
    "study1": sc.read_h5ad("study1.h5ad"),
    "study2": sc.read_h5ad("study2.h5ad"),
    "study3": sc.read_h5ad("study3.h5ad")
}

adata_integrated, model = integrate_datasets(
    adatas,
    labels_key="cell_type"
)
```